**Environment variables or chat: two ways to supply credentials**

Users who prefer to handle setup in conversation can say "configure GoodMem" and provide credentials interactively. Those who would rather keep settings in their environment can define these variables instead:

```
GOODMEM_BASE_URL
GOODMEM_API_KEY
```

Doing one or the other is the step that follows installing the GoodMem plugin, the AI agent memory infrastructure listed in the Claude plugin marketplace.